**Q: When reconnecting to a Claude Managed Agents session in PHP, I fetch the event history and then open the stream. History first seems logical. Is it right?**

Open the stream before you fetch anything. The stream only delivers events that occur after it opens, so an event emitted between your history call and a late stream opening could be missed. With the PHP SDK (1.0.0+, beta namespace), the order is: open the stream so it buffers, list history, then iterate the stream.

```php
$streamingClient = new GuzzleHttp\Client(['stream' => true]);

$stream = $client->beta->sessions->events->streamStream(
    $session->id,
    requestOptions: ['transporter' => $streamingClient],
);

// Next: list history with $client->beta->sessions->events->list($session->id)
// Last: foreach ($stream as $event)
```

The streaming Guzzle transporter is needed because PHP's default buffered PSR-18 client never returns for this open-ended stream.